**Q: I'm new to plugins. What can I actually type to start a task in Anthropic's HR Plugin, and how many options are there?**

You type a slash command, which is an explicit workflow that you invoke yourself. Anthropic's HR Plugin (`human-resources` in the knowledge-work-plugins repository) provides six of them:

- `/draft-offer` for offer letters
- `/onboarding` for a new hire's checklist and first-week plan
- `/performance-review` for structuring a review
- `/policy-lookup` for finding and explaining company policies
- `/comp-analysis` for analyzing compensation data
- `/people-report` for headcount, attrition, diversity or org health reports

All six work standalone when you supply the context and details, and they gain more when MCP connectors link them to your tools.